**Decision guide: does my MCP work need a scenario and a traceability file?**

This guide applies SEP-2484, the Model Context Protocol (MCP) Process proposal created 2026-03-27, which has Final status and is preserved as a historical record. A conformance scenario is a set of executable checks for protocol requirements. A traceability file is a YAML file called `sep-NNNN.yaml` in the conformance repository, and it links every normative requirement in a SEP's Specification section to its check or explains why the requirement is excluded.

| Situation | Scenario | Traceability file |
| - | - | - |
| Standards Track SEP with observable protocol behavior, moving to `Final` | Required | Required and complete |
| SEP whose requirements are all not protocol-observable | Not needed, because the SEP is exempt | No scenario to accompany |
| Scenario for existing spec behavior, not tied to a new SEP | Welcome | Not required |

**Choosing an exclusion type.** An in-scope SEP may contain requirements that have no check. Ask whether the behavior is observable at the protocol level.

- If it is observable but the framework cannot express it yet, it is a framework gap. "MUST retry on 503" needs fault injection, for example. Give the `excluded` reason and link a tracking `issue`.
- If it concerns client rendering, implementation internals or similar matters, the `excluded` reason alone is sufficient.

The whole-SEP exemption applies when all requirements are of the second kind.

**Who confirms the outcome.** SEP-1850 has the sponsor track reference implementation progress before marking a SEP `Final`. SEP-2484 extends that duty: the sponsor also confirms either a merged scenario tagged with the SEP number plus a complete traceability file, or an exemption documented in the SEP. None of these cases changes the tier definitions or thresholds of SEP-1730 (SDK Tiering).